# Design note: an approval service for spend limit increase requests

**Purpose.** Members of our Claude Enterprise organization file increase requests when they want a higher spend limit. A scheduled job will review them through the Spend Limits API, which exists for Claude Enterprise organizations and not for Claude Console ones. Each run collects pending requests, evaluates them against our policy, and approves or denies them.

**Input.** The job lists the queue with the Python SDK:

```python
increase_requests = client.beta.organization.spend_limits.increase_requests.list(
    status=["pending"], limit=100
)
```

We will not look up each requester's limit separately. A pending request names the member in `actor.user_id`, and its `spend_summary` is live data containing the effective `amount` (the cap now in force) and `period_to_date_spend`.

**Policy.** Members whose current `amount` falls below our threshold are approved automatically. Requests from members with larger caps go to a manual review queue.

**Notifications.** Our service sends the requester its own message about the decision. It therefore passes `suppress_notification: true` on both approvals and denials, written as `suppress_notification=True` in Python.

**Key and scopes.** The job runs on an Enterprise Admin API key. Listing requests takes `read:spend_limits`, and resolving them takes `write:spend_limits`. We also plan to show reviewers spend history from the cost endpoint of the Usage and Cost Analytics API, which needs `read:analytics`. A single key can carry all three scopes. Because the primary owner selects scopes at key creation, we will ask for the full set when the key is made.